**Same prompt, two different wait times. Which variables go into Claude API latency?**

*I sent near-identical requests from two setups and got different timings. Before I start blaming things, what am I even measuring?*

You're measuring latency, which in the Claude API is the time the model needs to process your prompt and generate its output. Several factors influence it. Model size is one, and the complexity of the prompt is another. The infrastructure matters as well, both the part that supports the model and the part behind your point of interaction with it. When two timings differ, check whether the model, the prompt or the place you call it from changed between the runs, since any of these can move the number.